A bug report reaches the maintainer of a Claude Code mod, a plugin whose hooks draw in the interface: "After installing yours, the line another add-on showed above my prompt is gone." On the maintainer's up-to-date install, both lines appear.

The reporter's version explains the difference. The strip above the prompt input is the band, the `AbovePrompt` render site. Before Claude Code v2.1.323, all mods shared one drawing there, and the element tree that a mod's `ui.render` hook returned replaced what the mods running after it drew. From v2.1.323, each mod gets its own row.

To support the older releases too, the hook puts the result of `await next(e)` among the children of the `Box` it returns, next to its own elements, and that `Box` has to stay valid. On v2.1.323 or later, that child doesn't draw other mods' rows.